**Q: How many questions per turn in the regulatory-legal setup interview?**

Two to three, and subparts count. The cold-start-interview skill in Anthropic's regulatory-legal plugin (claude-for-legal repository) explains that "Never ask more than 2-3 questions in one turn" means 2-3 answerable prompts. A single question with 5 subparts therefore counts as 5 questions and goes over the limit.

The skill gives Claude a practical test: can the user answer without scrolling? Questions that don't fit on one screen are too many. Where possible, Claude is to prefer structured tap-through questions, since those need neither scrolling nor typing.